# `--matter` and `--documents`: the two modes of the litigation-legal chronology skill

The chronology skill in Anthropic's litigation-legal plugin (repository anthropics/claude-for-legal) serves two practice settings. In either one, the skill regards the chronology as the backbone for a brief's statement of facts, for reserve and settlement memos, and for deposition and witness preparation. It automates the work on the reasoning that manual assembly is slow while AI handles structured extraction well, and it warns that poor inputs yield poor output.

| | `--matter` | `--documents` |
|---|---|---|
| Default for | In-house litigation counsel | Firm associates and paralegals |
| Focus | The matter's history | The production documents |
| Case theory read from | `matter.md`, along with key facts | The configuration |
| Material | Storage declared under `## Landscape` in CLAUDE.md, such as Google Drive, SharePoint, Gmail, iManage or a CLM | An eDiscovery export, a custodial file set or a Bates-numbered production |
| Output shows | What happened across the dispute, tagged for advocacy use | What the documents show, with Bates citations, tagged per the case theory |

One file is excluded on purpose in `--matter` mode. `history.md` is the running internal log of decisions, holds and reserve memos, and its contents do not go into the chronology.

The default mode comes from the `## Role` entry in the plugin's CLAUDE.md, and a flag overrides it for a single run. A user whose role is `solo` or `other` starts in `--matter`, but on the first run the skill mentions both modes and lets the user pick.

The two modes end in one structure: a timeline, 🔴/🟡/⚪ significance tags, a list of gaps, and a statement-of-facts (SoF) variant. What separates them is the profile of sources they draw on and the frame through which significance is judged.